**Giving agents context on a frequently changed app**

To give agents context about a modern app that changes often, a team can have Claude read the repository and write a first draft of a map. That map describes the code's main areas, the way each area is built and tested, the conventions the team follows, and the problems new engineers commonly hit. Correcting and merging the draft is the repo owner's job, after which it serves later steps. Anthropic recommends this approach in "The path to an AI-native SDLC," dated December 17, 2026.